An escape-room company's puzzle-design tool was written with the older, always-on reasoning switch. A teammate was told that a priming call should mirror real requests exactly, copied the switch into it, and now sees the call refused.

The switch is extended thinking, `thinking.type: "enabled"`, which the Claude API accepts only on Claude 4.6 and earlier models and on Claude Mythos Preview. The priming call is a prompt cache pre-warm, a `max_tokens: 0` request that writes the cache without a reply. Together they are an `invalid_request_error`. Mirroring is the right instinct, because thinking and effort settings are rendered into the prompt, but for extended-thinking traffic an exact match cannot be sent. Adaptive-thinking traffic (`{"type": "adaptive"}`) can be matched. For the puzzle tool, a pre-warm must omit the setting, and `cache_read_input_tokens` on the first real request tells whether it helped.